**Ramp limits on the Claude API**

Ramp limits concern how sharply an organization's use of the Claude API increases. They can cause a 429 `rate_limit_error` even while the organization is under its rate limits. Headroom against the rate limits therefore doesn't rule out a 429. When one appears right after usage rose steeply, ramp limits are a possible cause alongside rate limits and spend caps.